A rotating product shot, an atmospheric loop or a piece of abstract motion, made as b-roll rather than as user-generated-content-style (UGC) footage, is the sort of clip for which the QuickDesign skill points to a budget model. The same goes for a tight-budget job that needs only simple animation without a spoken voiceover, and for a request in which the user asks for Kling by name. Where neither voice continuity nor fidelity to several product references is needed, the skill's choice in the QuickDesign CLI is Kling 3 Pro.